`"profiles": ["host"]` in the `metadata` of a mapped Anthropic Compliance API Security posture event declares the `host` profile of Open Cybersecurity Schema Framework (OCSF) 1.6.0. A profile is an optional attribute set, and `host` is the one that carries `actor`. The activity's own `actor.type` is not placed in the OCSF `actor` object; it is copied unchanged to `unmapped.actor.type`.

```json
"metadata": { "profiles": ["host"] },
"unmapped": { "actor": { "type": "user_actor" } }
```